**Certificates** on the correct Claude Enterprise MCP tunnel is where an Owner may find an install's certificate authority (CA) fingerprint revoked during a domain or ID correction. In that case, replace the CA that setup created, and record the old fingerprint. The recorded value carries into the credential cleanup: use it in step 2, when comparing fingerprints with the wrong tunnel's installs, and in step 3, when revoking credentials on the wrong tunnel.